Two size thresholds change which model runs a security scan in Claude Desktop on third-party (3P): a single text file over 100 KB in a skill, and more than 400 KB of total text in a skill or plugin. Past either one, skill scanning uses one of the models that allow larger skills. An organization's model list may lack such a model, and from Claude Desktop 20.12914.0 a plugin is then scanned in parts by the usual model.